Noise and overfitting can both make a cheaper Claude configuration look better than it is. Noise is sizable: Anthropic saw the same starting configuration vary by several tasks across identical runs, so the baseline should be run repeatedly ahead of any change, giving the adoption gate a bar to compare against. Overfitting is caught by deciding adoption on a held-out split that stays unread during the search. Both safeguards are what make the result reliable for this Claude API skill command in Claude Code:

```text
/claude-api hillclimb
```